**We have a busy workspace already. Do I follow the normal create-workspace steps and just skip the creating part to get EFS on it?**

No, reuse has its own procedure. To put Enterprise Frontier Safeguards (EFS) on a Claude Platform workspace that already exists, follow Existing workspaces and Legacy ZDR (ZDR is Zero Data Retention) in place of the steps for a new workspace.

Because yours is busy, one caveat applies. Access Transparency, which records when Anthropic personnel access covered data, turns on permanently with EFS. In a workspace that carries traffic, though, some requests can stay uncovered by it for as long as they're kept. Weigh that gap against creating a new workspace.